Why does `tuf-repo-cdn.sigstore.dev` appear among the outbound destinations for MCP tunnels in Claude Enterprise? It is one of two hosts contacted during the verification that precedes an install or upgrade of the tunnel stack. The second host is `us-docker.pkg.dev`, and each is reached over TCP port 443. The component making these connections is cosign, not `tunnel-client`, `setup`, or `mcp-proxy`.